`ZVA_ENV` is an environment variable defined by the virtual-agent skill of the partner-built Zoom plugin, in Anthropic's knowledge-work-plugins repository. It sets the deployment region for Zoom Virtual Agent and is one of the Web Embed Runtime variables. The skill's reference gives two values for it, `us01` and `eu01`. A shell setting for the first of those regions looks like this:

```bash
export ZVA_ENV="us01"
```